**Sample values for a mocked service account?**

*I'm building a test fixture for the Claude API's Get Service Account endpoint. What realistic values should I use, especially for type, role and dates?*

Borrow from the documented example response for `GET /v1/organizations/service_accounts/{service_account_id}`. This excerpt shows some of its fields:

```json
{
  "id": "svac_01SDCCSbTxrXDpWc1phhtcfK",
  "created_at": "2024-10-30T23:58:27.427722Z",
  "name": "ci-deploy-bot",
  "organization_role": "admin",
  "type": "service_account",
  "updated_at": "2024-10-30T23:58:27.427722Z"
}
```

In the example, the `type` is `service_account`, the `organization_role` is `admin`, and the `name` is `ci-deploy-bot`. Timestamps are strings such as `"2024-10-30T23:58:27.427722Z"`. These are sample values for one service account, meaning one named non-human identity in an organization. Calling the real endpoint takes an OAuth access token with the `org:admin` scope, not an Admin API key.